**Activate error has no error_code**

*My handler switches on `error.details.error_code`, but activating External Storage sometimes returns errors without one. What are those?*

For Enterprise Frontier Safeguards customer-owned storage (in beta), use the HTTP status in that case:

- **400 without `error.details.error_code`:** Anthropic refused details of your bucket. On Amazon S3 that means the AWS account ID, bucket name, or region. On Google Cloud Storage it means the region, project number, or bucket name. The error's `message` explains what to do.
- **503 without `error.details.error_code`:** Anthropic was unable to run its check. Retry after a few minutes, and tell your Anthropic account team if it recurs. On Amazon S3, the attach request can return this 503 too.